While tidying up after a season, a ski-resort booking company's office manager removed several channels from Claude's admin settings in claude.ai and nearly disconnected the whole Slack workspace. The developer whose Terraform configuration manages Claude there wants such clean-ups blocked.

Claude Tag read-only mode, an organization setting that limits manual Claude Tag changes, handles these structural edits too. While it is on, a person cannot set up or remove a channel in claude.ai's administrative settings, and cannot disconnect a Slack workspace in claude.ai. Exceptions to the mode's refusals are listed in the Claude Tag read-only mode rules.

An organization owner turns on **API / Terraform read-only mode** on the **Advanced** tab of Claude Tag's **Slack** page. One consequence to plan for: the Claude Tag API (beta, Claude Enterprise organizations only) cannot disconnect a workspace either, so a deliberate disconnection requires an owner to turn the mode off first.